**Is a Claude Tag routine limited to reading chat messages, or can it cross-check them against our tracker?**

It can cross-check. A routine, meaning recurring work that Claude runs on a schedule in Claude Tag, has the tools connected to its channel available when it runs. Because of that, it can compare sources and post only the items that need someone's attention. For example, a weekday routine can read an onboarding tracker alongside yesterday's conversation in the channel, then flag work that a thread describes as slipped while the tracker still shows it on time. The tools in play are those connected to the routine's channel, so set the routine up in a channel where the tracker is connected.